**Q: We already set `betas` on the Anthropic Terraform provider itself. If I also set `betas` on an `anthropic_beta_skills` data source, those values get added on top, right? I'd hate to wipe out the provider-level ones by accident.**

That's right. On the `anthropic_beta_skills` data source, which lists skills, `betas` is an optional list of strings holding values to send in the `anthropic-beta` header. They are sent in addition to the `betas` set on the provider, so the provider-level values stay in effect. You only need to list the extra values that this particular data source should send, and you can omit the argument entirely if the provider's own `betas` already cover what you need.